A shift supervisor prints the morning report on a black-and-white printer. On a crowded floor map, he needs to tell which machines are in trouble when red and green look alike.

The words tell him. In the Claude for Manufacturing plugin, the floor schematic of the `daily-production-report` skill never shows status by colour alone: every machine prints a word or glyph with its state. The state words are `OK`, `WATCH`, `POOR`, `DOWN`, `NO DATA`, `OEE N/A` and `UNCONFIRMED`, and none is ever dropped to make room.

When a box is tight, the machine's name is abbreviated first, and the full name stays in the table. Text is not shrunk to fit either: nothing goes smaller than the house style's `--text-xs` size. A name that does not fit at that size is shortened, so the supervisor looks up the full name in the table.